Tracy AI Interviewer, Qode's plugin in the Claude marketplace, drafts an interview from two pieces of information: who the user is interviewing and what the user wants to find out. From these it suggests a title, 5 to 8 questions and the fields that each result should report. The user reviews and edits the questions in the chat and then saves the interview.